The clinical-note-extract skill, part of the healthcare plugin in Anthropic's GitHub repository anthropics/healthcare, records how a clinical finding relates to the patient on three independent assertion axes rather than one label. The axes are `presence`, `temporality` and `experiencer`, and their defaults are `present`, `current` and `patient`. The skill's reference file, `references/assertion-classes.md`, instructs: "Set only the axes the note moves off default; omit the rest."